`/claude-api build-eval` sits ahead of `/claude-api hillclimb` for any Claude-powered app that lacks an eval script. Hill-climbing, the loop of measuring, changing and measuring again, should not begin in that state, because changes made without an eval amount to editing and hoping. The developer runs the build-eval flow first. Two outputs mark the point of return to hill-climbing: a script and a baseline number, meaning the score of the app before any changes.